Credit, fraud, onboarding and compliance teams that need to build automated decisions, run them and monitor them are the users described for one financial-services product in the Claude marketplace on claude.com. AI models and the product's own agents form part of the decision logic, the listing says. That product is Taktile, its agents are called Taktile Agents, and the listing's own label for it is "the AI decision platform for financial services."